After enabling async tools on a meal-planning app's agent, a QA engineer wants evidence that users can chat during a slow grocery price check. Async tools, part of Claude Managed Agents (beta, header `managed-agents-2026-04-01`), let the agent respond while tool calls run.

The check is to send a `user.message` while a call is open. The agent can reply with an `agent.message` before the call's result arrives. One possible order, with status events omitted and `E1` as the call's event ID:

```text
agent.custom_tool_use      E1, price_check
user.message               "Meanwhile, suggest a dessert."
agent.message              the suggestion
user.custom_tool_result    E1
agent.message              the prices
```

The client sends the two `user` events. Other orders are also correct, so neither the automated test nor the app should rely on the reply coming before the call's result.